Architecture transformation, in Anthropic's Code Modernization Playbook, refers to development teams using agentic coding solutions to break up monolithic applications into microservices. The resulting services can be developed, deployed and scaled independently. The playbook states a condition: the work requires careful analysis of existing code to identify service boundaries, shared data dependencies and transaction boundaries.